**Are Claude Code's replace and append system prompt flags mutually exclusive? I have a custom base prompt in a file and want to add one line per run.**

They can be combined. Pass `--append-system-prompt` or `--append-system-prompt-file` together with `--system-prompt` or `--system-prompt-file`, and Claude Code replaces the default prompt while still appending your extra text:

```bash
claude --system-prompt-file ./prompts/review.txt --append-system-prompt "Always use TypeScript"
```

A second kind of combination depends on your version. From Claude Code v2.1.283, you can pass a flag alongside its own file form, such as `--append-system-prompt` with `--append-system-prompt-file`, and both are used. Remember that replacing drops the default tool guidance and safety instructions.